# Who hears about unified Claude, and when: questions and answers

**I administer Claude for an Enterprise organization. Is there material on adopting unified Claude?**

Yes. Claude Academy has a collection named "Move your organization to unified Claude," written for Enterprise Owners, admins and security teams. It leads them from their first read through to full rollout of unified Claude, which joins chat and Cowork in one experience.

**Which colleagues should I inform first?**

IT, security and procurement. In the opening stage, "Understand the change," you look at what changes for your members and then forward that information to those three groups.

**When do I tell the rest of the organization?**

That belongs to the fourth and final stage, "Roll out to everyone," in which you tell people what changes.

**Is an announcement all that the final stage involves?**

No. "Roll out to everyone" pairs the explanation of what changes with a second action, which is giving people a first task.

**Both the first and last stages mention what changes. How do they differ?**

They differ in who receives the information and in what accompanies it. In "Understand the change," you see for yourself what changes for members and forward it to IT, security and procurement. In "Roll out to everyone," you tell the people in your organization what changes, and a first task comes with the message.